Tunde builds support tooling for an online retailer that runs its agents through Amazon Bedrock. He'd like to define those agents and their memory in code, and he asks which kinds of things he can actually declare.

Setting `platform = "bedrock"` in the Anthropic Terraform provider manages Claude Managed Agents on Amazon Bedrock. It requires `aws_region` and `aws_account_id`:

```terraform
provider "anthropic" {
  platform       = "bedrock"
  aws_region     = "us-east-1"
  aws_account_id = "123456789012"
  workspace_id   = "proj_example"
}
```

The available set is small. Only `anthropic_beta_bedrock_agent`, `anthropic_beta_bedrock_memory_store`, `anthropic_beta_bedrock_memory`, and their data sources work on Bedrock. The restriction runs in both directions: those three types and their data sources aren't available on any other platform. Tunde can declare his agents, memory stores, and memories under this block, but none of the provider's other resource types.